A regional sales manager knows that the company photographed its new product line last spring, but after an hour of scrolling through the shared library she still cannot locate the picture she needs.

Olivier Grenet, CTO and co-founder of the digital asset management provider Wedia, described this as the central difficulty. "We have clients who produce thousands of images per month, 20,000 to 30,000 images. And we need to allow everyone to access and promote them," he said. "The real issue is finding the image."

Wedia therefore needed a way to generate image metadata, the descriptions that make a file searchable, automatically. The metadata had to be accurate and detailed, produced at scale, and available in multiple languages for a global client base. Wedia integrated Claude into its platform to meet that need.